**Does sharing a vault give the lead agent GitHub access?**

It doesn't, if the lead's definition never declared the GitHub MCP server. Servers are declared per agent in Claude Managed Agents (beta), so when a researcher subagent alone declares GitHub, the agent that the session runs can't use that server. The researcher still needs its credential, and that arrives in the researcher's thread from the session level. In the Python SDK it travels through `vault_ids`:

```python
session = client.beta.sessions.create(
    agent=lead_agent.id,
    environment_id=environment.id,
    vault_ids=[vault.id],
)
```